Renata runs the platform team at a furniture retailer. Her C# developers swap credentials by hand whenever they move between projects, and she is checking which sign-in options the Anthropic client offers before anyone writes another helper script. The projects still reference Anthropic.Aws 0.2.0.

The next release is where those options arrived. Version 0.3.0 of Anthropic.Aws, the AWS package of the Anthropic C# SDK, was released on 2026-05-05 and added three authentication features to the client: Workload Identity Federation, interactive OAuth, and auth profiles. All three came in that single release, so Renata doesn't need to track a separate version for each. She moves the projects from 0.2.0 up to at least 0.3.0, then has the team evaluate Workload Identity Federation, interactive OAuth, and auth profiles against what their scripts currently do.